A ski-resort app's agent is about to start calling a snow-report provider, and storing the provider's token fails with a `400` error. The app runs on self-hosted Claude Managed Agents with the egress gateway on, and the token is meant to be an environment variable credential, where the sandbox sees a placeholder instead of the secret.

The server checks two things about the credential's network access. Its `networking` must have the type `limited`, and each host in its `allowed_hosts` must already be on the server's `egress.allowed_hostnames` list. The snow-report host wasn't on that list.

Adding the exact hostname, with no wildcard, is the first half of the fix. The change must also be applied. On Docker Compose, where the list is `CMA_EGRESS__ALLOWED_HOSTNAMES` in `.env`, run:

```bash
docker compose up -d
```

On Kubernetes, follow the steps under "Apply a change to the settings file".